**I'm new to managing Claude Desktop on 3P. Can our internal connector show our own logo, and what format does it need?**

Yes. Use the `icon` string on the connector's entry in `managedMcpServers`, the list of MCP servers that administrators manage. The value is a PNG or JPEG image written as a base64 `data:` URI, with a ceiling of 4,096 characters. A PNG of 48 by 48 pixels or smaller works well.

There is a second reason to keep the image small. Windows Group Policy stores the entire `managedMcpServers` list as one value of at most 65,535 characters, so every icon shares that space with all of your other entries. Several icons near the 4,096-character maximum take up a large part of it.